**Q: What are my choices for handling certificates on a Claude Enterprise MCP tunnel, and what separates them?**

There are three, and they differ in how much you leave to the setup component of the tunnel stack you deploy. CA below means certificate authority.

| Option | CA created and added by | CA key location | Server certificate issued and renewed by |
| --- | --- | --- | --- |
| Setup token | Setup component | Deployment | Setup component |
| Your own CA | You, then an Owner | Deployment | Setup component |
| Your own server certificate | You, then an Owner | Your own certificate system | You |

"Owner" means someone with the Owner or Primary Owner role, who adds the CA in claude.ai.